`disableDesktopLocalSessions` set to `true` makes the Claude desktop app refuse to start or resume a Code session on the device. The refusal includes an SSH connection that points back to the same machine. Local sessions that already exist stay in the list but can't continue. SSH sessions to other hosts and cloud sessions are unaffected. The key is a managed setting that requires Claude Desktop v1.37937.0 or later, and the Claude Code terminal CLI ignores it.